Five tools are available to Claude for working with a Configure profile, the memory that a user takes along between AI assistants. Two have "remember" in their names, `configure_profile_remember` and `configure_profile_remember_many`. The other three are `configure_profile_read`, `configure_profile_search` and `configure_profile_forget`. The plugin that supplies this set is Configure Memory, found in the Claude marketplace on claude.com.